**Q: Is `KillMode=mixed` always the right systemd setting for the Claude Code self-hosted runner orchestrator?**

Not always. The answer depends on how your `spawn-runner` hook, which the orchestrator runs to start on-demand runners, launches them.

When the hook submits its workload to a platform and exits, use it: run the orchestrator as the unit's main process and set `KillMode=mixed`, which sends `SIGTERM` to that process alone.

When the hook starts runners as processes in the orchestrator's own unit, the setting has a cost. Those runners receive no `SIGTERM`. systemd later sends them `SIGKILL`, so they exit without draining their sessions or running their `post-session` hook.

Self-hosted environments, which run Claude Code cloud sessions on your infrastructure, are in public beta on Team and Enterprise plans.